**After updating Claude Code, one of my skills started running in the background and I never asked for that. What happened, and can I undo it for just that skill?**

Check whether the skill has `context: fork`. Claude Code 2.1.218 changed skills with that setting so that they run in the background by default. The opt-out works per skill: give the skill `background: false` alongside the fork setting.

```yaml
context: fork
background: false
```

Other forked skills that lack `background: false` keep the default from 2.1.218 and run in the background.